So that the client can review a sell-side M&A letter, a track changes version is prepared. The letter itself is delivered as a Word document in .docx format, with professional letter formatting and a placeholder where the firm letterhead goes. These deliverables are listed in Step 5, the output step, of process-letter, a skill in the Investment Banking plugin within Anthropic's anthropics/financial-services repository.